**Knowing when a Bedrock thread has no more events to list**

A missing cursor is the sign that you have reached the last page of a thread's events in Claude Managed Agents on Amazon Bedrock. While results remain, the beta List Session Thread Events response includes an opaque string that begins with `page_` and fits the pattern `^page_[A-Za-z0-9_-]+$`. Once nothing is left, the response leaves that field out. The field to check for is `next_page`.